**Epiq AI plugin for Claude: the existing Epiq permissions still apply, correct?**

Correct, according to the plugin's Claude marketplace listing. It says the Epiq AI plugin ensures data security and governance "with the same Epiq AI permissions and controls." In other words, when the plugin surfaces Epiq AI™ project and matter information in Claude for legal and compliance fact research, the listing's claim is that the permissions and controls from Epiq AI itself carry over to that use. One of the plugin's five tools, list_my_accounts, appears on the same marketplace page alongside list_projects and the search tools.